**A conversation about two results that disagree**

Two engineers are comparing files saved from the Compliance API's Security posture endpoint (`GET /v1/compliance/organizations/{organization_id}/security_posture`), which reports the state of most of a Claude Enterprise organization's security controls.

**Tomás:** March's file and April's file differ, yet we froze every setting for that month. One of them has to be wrong.

**Ines:** Both can be right. The settings are only one input to the result. The calendar is another: when an end date comes, the outcome can move although nobody touched anything.

**Tomás:** I see no dates involved in this control.

**Ines:** Then consider Anthropic's side. Anthropic can change a recommended value, and that alone can alter our result. Our configuration stays the same while the recommendation moves.

**Tomás:** What about this other one? We accepted the risk on it, and controls with an accepted risk in effect are rated `passed`.

**Ines:** The words "in effect" matter there. Compare `current_value` in both files. If Anthropic rewords a control's current value, an accepted risk on that value is not in effect.

**Tomás:** Only the wording has to change?

**Ines:** Yes, rewording is enough.

**Tomás:** Then let me ask the endpoint for mid-March and find the day it flipped.

**Ines:** It has nothing from mid-March to give. Each call evaluates all controls at the time of that call and stores no result, so earlier results are not kept there. A query parameter for a date would just get a 400, since the endpoint accepts none.

**Tomás:** So these two files are our whole history.

**Ines:** They are. To narrow a change down to a single day, we need to call daily and save each response ourselves.